Having sent the agent its assignment successfully, the author of a vineyard harvest planner went hunting for a second method to return sugar readings the agent had requested. Claude Managed Agents (beta) uses one call for both. `client.beta.sessions.events.send` takes the session ID plus a list of events, written `events=[...]` in Python and `{ events: [...] }` in TypeScript. The event's `type` tells the two uses apart: `user.message` carries the task, and `user.custom_tool_result` answers a call to a custom tool (one the client runs). Each has `content` as a list of blocks.

```python
client.beta.sessions.events.send(
    session.id,
    events=[{"type": "user.message", "content": [{"type": "text", "text": task}]}],
)

client.beta.sessions.events.send(
    session.id,
    events=[{
        "type": "user.custom_tool_result",
        "custom_tool_use_id": event.id,
        "content": [{"type": "text", "text": result}],
    }],
)
```

In the second call, `event` is the `agent.custom_tool_use` being answered. The server can refuse that answer with a 400 if the call's thread is already archived.